Calling Claude in Microsoft Foundry from Go starts with fetching the Foundry package of Anthropic's Go SDK, and Microsoft Entra ID authentication calls for a second download, the Azure Identity library:

```bash
go get github.com/anthropics/anthropic-sdk-go/v2/foundry
go get github.com/Azure/azure-sdk-for-go/sdk/azidentity   # Entra ID authentication
```

From C#, Foundry support likewise comes from a platform-specific package, whose name is `Anthropic.Foundry`:

```bash
dotnet add package Anthropic.Foundry
```